**I thought `"model": null` in a Claude Managed Agents override meant "use whatever the agent has." Session creation gives me a 400 instead. Why?**

In an `agent_with_overrides` object, `null` asks the platform to clear a field for that session. A session can't run without a model, so Claude Managed Agents (beta) rejects the request with the 400 error `agent_model_required`.

Inheritance comes from leaving the key out. With no `model` key, the session takes the model from the agent version it references. This Python call clears the skills and keeps the agent's model:

```python
session = client.beta.sessions.create(
    agent={
        "type": "agent_with_overrides",
        "id": agent.id,
        "skills": [],
    },
    environment_id=environment.id,
)
```